Daniel, an operations planner, has his zip file on the new laptop and has already set up Claude Desktop there. Partway through loading it, the app asks whether the file is his own export, and he isn't sure which button to press.

In Claude Desktop on third-party (3P), the import starts at **Settings > Import & export**. Daniel clicks **Import…**, then **Choose file…**, selects the zip file, continues to the **Review** step and clicks **Import**. The question about ownership comes next. **Import as my own** should be clicked only for a file that the user made themselves. **Import sessions only** imports the sessions, and only the projects and attached files that those sessions use.

Daniel made this export on his old laptop, so he clicks **Import as my own**. The import adds to the data on the new device and replaces nothing.